A `sandbox` key in an organization's managed settings for Claude Code can cause `claude plugin eval` (v2.1.269 or later) to refuse runs that grant a shell tool. The error begins:

```text
A shell tool (Bash or PowerShell) was granted but this machine cannot confine it (no sandbox backend on this platform, or it is not installed)
```

There are two ways forward: ask your administrator whether that setting can change for your machine, or drop the shell grant from that run.